No signing key appears anywhere in the handler's source code, yet webhook signatures still get verified. How? In a Claude Managed Agents self-hosted deployment that wakes workers by webhook, the Anthropic SDK method `client.beta.webhooks.unwrap()` pulls its `whsec_...` key from the process environment on its own. The variable that must be set for this to work is `ANTHROPIC_WEBHOOK_SIGNING_KEY`.